`@modelcontextprotocol/server-pdf`, the local MCP server used by the PDF Viewer plugin in Anthropic's knowledge-work-plugins GitHub repository, works without credentials. It asks for no API keys, and no authentication is needed. The server runs on the user's own machine via `npx` and serves as the plugin's PDF viewer and annotator.